**Giving Claude a Python function without running another process**

Regular MCP servers need processes of their own, separate from the application. A developer who simply wants Claude to call one of the application's Python functions can avoid that with the Claude Agent SDK for Python, where the function is served by an MCP server living inside the Python program itself. This in-process SDK MCP server is the mechanism behind what the SDK calls a custom tool, a feature that `ClaudeSDKClient` adds over `query()`.